To make the smallest beta call to `claude-opus-5-6` with the Anthropic C# SDK, a program imports the beta namespace, names the beta flags it wants and sends a user turn through the beta client path of the Claude API:

```csharp
using System;
using Anthropic;
using Anthropic.Models.Beta.Messages;

AnthropicClient client = new();

var response = await client.Beta.Messages.Create(new MessageCreateParams
{
    Model = "claude-opus-5-6",
    MaxTokens = 4096,
    Betas = ["<beta-flag>"],
    Messages = [ new BetaUserMessageParam { Content = "..." } ],
});
```

Here `<beta-flag>` and `...` are placeholders. The user turn's type is `BetaUserMessageParam`, the beta counterpart of `UserMessageParam`, and the flags go in `Betas`.